An `env_...` ID is needed before any Claude Managed Agents session can send tool execution to a container you run. One Python call on the SDK's beta namespace creates the environment behind that ID, using a client built with `anthropic.Anthropic()`:

```python
environment = client.beta.environments.create(
    name="self-hosted", config={"type": "self_hosted"}
)
```

Settings for pools, capacity and networking have no place in the request, as you manage them in your own infrastructure. That leaves `{"type": "self_hosted"}` as the full `config` for `client.beta.environments.create`.